# Claude and Claude Code under one Team or Enterprise subscription

An organization on a Claude Team or Enterprise plan gets two Anthropic products through a single subscription. The first is Claude itself, reached on the web and through the desktop and mobile apps. The second is Claude Code, which runs in the terminal.

Claude Code is a command line tool. It puts Claude models directly in the terminal, where a user can hand off complex coding tasks while keeping transparency and control over the work.

The two products suit different kinds of work. Claude is the choice for writing, research, analysis and collaboration across teams. Claude Code is the choice for terminal-based coding workflows and development tasks. An engineer might draft a project proposal with Claude in the desktop app in the morning, then delegate a coding task to Claude Code from a terminal in the afternoon, and the same subscription covers both.

Access to Claude Code comes through a seat, which is a member's place on the organization's plan. On the Team plan, every seat includes Claude Code. Premium seats on that plan differ in the amount of usage they offer: they give more of it, for team members whose workloads are heavier.

New Enterprise plans and self-serve Enterprise plans have a single seat type, the Enterprise seat. Claude Code comes with it, and no additional purchase is needed. Older Enterprise plans are the exception, because only some of their seat types include Claude Code.